**How a user can add code that runs inside Claude Code**

Installing from a marketplace that the organization's plugin settings permit is one way a user brings in a plugin that executes code within Claude Code. Pointing `--plugin-dir` at a directory is the other. Both stay available while administrators have configured no mod settings, because this kind of plugin, called a mod, is enabled by default as of Claude Code v2.1.286.